**We haven't hooked up any of our HR systems yet. I assume /policy-lookup in Anthropic's human-resources plugin is useless until we do?**

That assumption is wrong. The skill labels its standalone mode "always works", which means no connector is required. You can ask any policy question in plain language, or paste your employee handbook into the conversation so that Claude can search it. The skill promises clear, jargon-free answers in this mode. Connecting tools adds to that baseline: a knowledge base connector allows automatic searching of the handbook and policy documents, and an HRIS (your HR system of employee records) supplies details specific to an employee.